Microsoft Foundry plays a part in linking an Azure subscription to an Anthropic organization. A Claude model has to be deployed in Foundry, in the very subscription you want to link, before you begin the steps in the Verification Portal. This prerequisite is listed specifically for Azure.